**My idle notice showed up in the Claude Code transcript, but Claude never reacted to it. Another time the status line was missing. What's going on?**

Both symptoms match the `hold` inbound control. Inbound controls govern what a session accepts from your other sessions, and they apply to idle notices (the one-time signal that another session on your machine went idle or exited) just as they do to messages. With `hold` on either side, the notice still arrives, but reduced. When the watched session is on `hold`, it omits the one-line status from its turn. When the asking session is on `hold`, the notice appears in your transcript without being delivered to Claude. Idle notices need Claude Code v2.1.236 or later in both sessions.